A stopped session, in the context of a risk detection pause in Claude Managed Agents, is one that was running when an administrator paused its flagged agent. After the agent has been resumed, that session continues when its next message arrives. Its sandbox is a separate matter: the pause ended it, and resuming the agent does not bring it back.